# Decision guide: is an advisor the right setup for your Managed Agent?

In Claude Managed Agents (beta header `managed-agents-2026-04-01`), an advisor is a stronger model that a mid-tier working model can consult during a turn. The questions below help decide whether and how to use one.

**Is most of the task routine, with a few hard calls?** That is the case the advisor serves. It spares you from paying for the most capable model on every turn, and from building your own escalation that spots the hard case, bundles the context, calls a larger model and merges the reply.

**Do you also need subagents?** You can have an advisor without them. A `multiagent` roster whose only entry is the advisor is valid, and such an agent consults but spawns nothing.

**Can you say which decisions deserve escalation?** You should be able to, because the system prompt is where the consultation policy lives. For an agent that designs HTTP APIs, the prompt can list choices that are costly to undo once clients depend on them: identifier and idempotency schemes, pagination contracts, error semantics and versioning. It can then tell the agent to handle routine drafting alone, act on any guidance it receives, and say what it changed.

**Do you need a spending ceiling?** Advisor tokens are billed on top of the working model's tokens. No per-consultation cap exists, and only the consulting turn bounds the spend. A session budget makes an agent that escalates too eagerly pause at a known limit. In the Python SDK, pass it to `client.beta.sessions.create`:

```python
budget={"type": "limit", "max_list_cost": {"currency": "USD", "amount": "500"}}
```

The amount is in cents, so `"500"` sets a $5 ceiling.